`client-letter`, the routine-correspondence skill in the legal-clinic plugin of Anthropic's anthropics/claude-for-legal repository, keeps three kinds of content out of its template letters: substantive advice, bad news and case strategy. The skill sends those matters to the `/status client` command or to a conversation instead. For substantive advice in particular, it names a conversation with the professor as the alternative to `/status client`.